The pia-generation skill, part of the privacy-legal plugin in Anthropic's claude-for-legal repository, separates two activities. Producing an internal Privacy Impact Assessment counts as research and documentation. Submitting a DPIA, the more formal assessment document, to a supervisory authority, or voluntarily disclosing one to a regulator in response to an inquiry, is what the skill calls "the consequential act." Its reason is that the document becomes part of the supervisory record, and any material omission or error becomes enforcement exposure.